An aquarium-maintenance business wants its scheduling app to turn water-test readings into friendly notes for customers. The contractor who took the job has drawn up a setup checklist and needs to know which items must be finished before the app can make its first call to Claude.

Two items are prerequisites for the Claude API. The first is a Claude Console account, available at `https://platform.claude.com/`. The second is a way to authenticate. Signing in with the CLI, Workload Identity Federation and a Developer API key are among the methods, and the choice depends on where the code runs.

Once both are in place, the scheduling app sends its requests to the Claude API, a RESTful API whose base URL is `https://api.anthropic.com`. Endpoint paths are added to that base, so a message to Claude goes here:

```http
POST https://api.anthropic.com/v1/messages
```